Leo, a hobbyist building a kitchen display in Python, has a response from Claude holding two tool requests and isn't sure what the next messages should look like.

With the Anthropic Python SDK, he collects every `tool_use` block (a tool request), appends Claude's turn unchanged, and appends one user message holding a `tool_result` for each request. Here `MESSAGES` is his conversation list, and `get_weather` and `get_time` are his own functions:

```python
def process_tool_call(tool_name, tool_input):
    if tool_name == "get_weather":
        return get_weather(tool_input["location"])
    elif tool_name == "get_time":
        return get_time(tool_input["location"])
    else:
        raise ValueError(f"Unexpected tool name: {tool_name}")

tool_calls = [block for block in response.content if block.type == "tool_use"]
MESSAGES.append({"role": "assistant", "content": response.content})
MESSAGES.append(
    {
        "role": "user",
        "content": [
            {
                "type": "tool_result",
                "tool_use_id": tool_call.id,
                "content": process_tool_call(tool_call.name, tool_call.input),
            }
            for tool_call in tool_calls
        ],
    }
)
```

The `tool_use_id` links each result to its request. Leo then sends `MESSAGES` in another `client.messages.create` call, and the same code works when only one tool was requested.